"We already check what goes into the chatbot," says the owner of an online language school, "but clever students keep trying to talk it out of its rules. Is there something that can spot those attempts?"

The extra layer that Anthropic's Zero Trust for AI Agents guide describes for this is constitutional classifiers. These are AI-based systems that scan both prompts and responses for manipulation attempts, so they add detection on top of other prompt injection defenses such as input isolation. The owner's next concern is that a stricter filter might turn away honest questions, which is called over-refusal. According to the guide, Anthropic's approach blocked 95% of jailbreak attempts in testing with minimal increase in over-refusal rates. That figure is a testing result reported for Anthropic's approach.